**Troubleshooting: plugin code that breaks on Anthropic Python SDK 2.21.0 or later**

Version 2.21.0 of the Anthropic Python SDK (2026-12-14) added support for plugins and plugin marketplaces outside beta. Several changes in that release affect callers of the beta plugins methods.

**Symptom: the `set` method for an installation setting is gone.** The beta method that writes a plugin's installation setting was renamed from `set` to `update`, the name it has outside beta. The CLI command was renamed the same way, so scripts need the same edit.

**Symptom: requests no longer carry `ce-plugins-2026-09-01`.** This is expected. The beta plugins methods and commands stopped sending that beta header because the API no longer needed it.

**Symptom: an error type with a Beta prefix cannot be found.** The errors and details types for six codes lost their Beta prefix and moved out of the beta namespace: `plugin_name_taken`, `registration_pending`, `scan_failed`, `scan_pending`, `skill_name_taken` and `unsupported_charset`. Refer to the unprefixed types outside the beta namespace.

**Symptom: `organization_member` is missing as a target.** The target of an installation setting lost its `organization_member` variant in this release. Remove the code paths that build or match it.

**Symptom: a check on scan results never matches, yet no error appears.** The field `content_scan.reason` became an enum, and its values switched from kebab-case (words joined by hyphens) to snake_case (words joined by underscores). For example, `credential-exposure` became `credential_exposure`. A comparison with an old string simply stops matching, so this problem produces no exception to search for. Update each compared string to the underscore spelling.